Priya, a data analyst, wants her AI assistant to fetch weather figures from an online service and also to read the scripts in her project folder. She plans to install two helper programs on her laptop.

Both helpers are Model Context Protocol (MCP) servers, but only one belongs there. A local MCP server is an ordinary process running under her user account, able to read whatever she can read and to open outbound connections anywhere. That exposure is justified when the server needs something from the machine: reading the working tree, driving a local tool, or reaching hardware.

The project-folder server qualifies. The weather server only wraps a remote API, so running it on the laptop gains nothing while bringing every local-server risk. Before each install, Priya asks what the server actually needs from her machine.